"They're neighbors on the list, so they must cost about the same," says a product manager on a construction-estimate review tool, pointing at the two highest options in a Claude request. The developer wants evidence before agreeing.

The options are `xhigh` and `max`, the top two levels of effort, the Claude API setting that determines how many tokens Claude spends on a response. Anthropic's three-run sweep on Claude Opus 5.5 found them far apart. At `xhigh`, responses used 655–722 output tokens with 234–275 thinking tokens. At `max`, they used 3,352–6,835 output tokens with 2,958–6,427 thinking tokens.

Those ranges came from one prompt that asked for a recommendation in under 200 words, and other prompts and models give different counts. The developer can get numbers for this product by sending real estimates at both values of `effort` in `output_config`, provided the chosen model supports them, since only certain models do.